Stacks that were customized need extra terminal setup before self-hosted Claude Managed Agents is rolled back on Docker Compose. A custom project name gets exported as `COMPOSE_PROJECT_NAME`. Extra Compose files get named in one list, which can't leave out `docker-compose.yml` or a `docker-compose.override.yml` if there is one. With `docker-compose.egress.yml` as the extra file, the list goes into `COMPOSE_FILE` like this:

```bash
export COMPOSE_FILE=docker-compose.yml:docker-compose.egress.yml
```